The tax snapshot in the Claude for Financial Advisors pre-meeting template draws on the estate platform and names the tax year it covers. It lists filing status, AGI (adjusted gross income), taxable income, federal tax, state tax, capital gains, dividends and deductions. It finishes with the federal and state brackets, given as the platform returned them. The snapshot sits under Planning Opportunities, after the plan snapshot.